The Claude in Chrome research preview, as Anthropic announced it in August 2025, was reached through a waitlist at claude.ai/chrome. Joining the list was the first step for anyone who wanted to take part in testing the browser extension. After being granted access, a participant could install the extension from the Chrome Web Store and then authenticate with their Claude credentials.